A release engineer is retiring an old deployment pipeline and wants to stop it from trading its external OIDC identity for Anthropic credentials. That trade happens through a federation rule, an authorization rule that binds an outside OIDC identity to Anthropic, and the Claude API shuts a rule off with the Archive Federation Rule endpoint.

The call is a POST to `/v1/organizations/federation_rules/{federation_rule_id}/archive`. Its one path parameter, `federation_rule_id`, is a string holding the ID of the rule to archive, such as `fdrl_01SDCCSbTxrXDpWc1phhtcfK`. For that rule, the engineer sends the request to:

```
POST https://api.anthropic.com/v1/organizations/federation_rules/fdrl_01SDCCSbTxrXDpWc1phhtcfK/archive
```

The request needs an OAuth access token with the `org:admin` scope, because this endpoint does not accept Admin API keys.